**How do I find where my Bing Ads money is leaking?**

Use `microsoft-search-terms-waste`, a skill in the Microsoft Ads Skills by PaidSync.ai plugin that is built to find wasted spend in a Microsoft Advertising (Bing Ads) account. Among the things it looks for are search terms that cost money and never convert. It also surfaces irrelevant themes, grouped by word, and it identifies weak syndicated search partner sites. This skill is the one behind the "search terms and negatives" area of the plugin's description. To run it, the plugin can use your Microsoft Advertising reports or work live through the bundled PaidSync connector, and its listing says the skills ask for approval before any change.